HailGuard was described as TAMKO Building Products' newest shingle when CEO David Humphreys spoke with Anthropic, and it was his example of Claude acting as a thought partner in research and development. He said the team developing HailGuard considered two and a half times as many raw materials as it had for the product HailGuard replaces. By his account, the team also tested 50 percent more formulations and cut the development cycle in half.